**Q: A teammate's limit had an automatic raise. I changed the amount by mistake, then set it back to the raised figure. So it'll still revert on schedule like before?**

No. For a limit with an automatic raise, shown as `auto_raise` on the `anthropic_beta_spend_limit` Terraform resource, setting a different amount before the revert ends the raise for good. That holds whether the change came through the API or in claude.ai. `auto_raise` becomes `null` and the limit is not reverted, even though you later wrote the raised amount again. Had you only set the same amount, the raise would have stayed in place and the limit would still revert. A new raise can start on the same limit if an increase request is automatically approved in a later period.